**In Python, do I send the prompt or open the stream first with Claude Managed Agents, and how do I know when to stop reading?**

Open the stream, send the `user.message` event inside the `with` block, and then iterate. In Claude Managed Agents (beta), the agent's text arrives on `agent.message` events as text blocks in `event.content`. Stop on `session.status_idle`, provided `event.stop_reason` is set and its `type` equals `"end_turn"`. Given an existing `client` and `session`:

```python
with client.beta.sessions.events.stream(session.id) as stream:
    client.beta.sessions.events.send(
        session.id,
        events=[
            {
                "type": "user.message",
                "content": [{"type": "text", "text": "What's the weather in Lisbon?"}],
            }
        ],
    )
    for event in stream:
        match event.type:
            case "agent.message":
                print("".join(b.text for b in event.content if b.type == "text"))
            case "session.status_idle":
                if event.stop_reason and event.stop_reason.type == "end_turn":
                    break
```

An agent with custom tools also needs a case for `agent.custom_tool_use`.